**Q: I was told that to see what an MCP App tool returns, I have to open the web MCP Inspector and run it there. I only need the data for a script. Is a browser really required?**

No browser is needed for the data. An MCP App is a tool that carries a UI widget, and the MCP Inspector CLI can fetch its full result payload:

```bash
mcp-inspector --cli --transport http --server-url https://example.com/mcp \
  --method tools/call --tool-name <tool> --tool-args-json '{"zip":"10001"}' --format json
```

Put your tool's name after `--tool-name` and its arguments, as JSON, after `--tool-args-json`. The `--format json` flag gives your script JSON output. Save the browser for inspecting the rendered widget.